**If we miss a `betas` argument on a plain `models.list` call during the upgrade, our tests will blow up and show us, right?**

Only in some languages. With the Claude SDKs for API version `2026-10-21`, a leftover `betas` on the non-beta Models `list` or `retrieve` method behaves like this:

- **Python** raises a `TypeError`, and a type checker flags the argument too.
- **PHP** throws `Error: Unknown named parameter $betas`.
- **Ruby** accepts `betas:` without raising, but it no longer sets the `anthropic-beta` header.

Ruby is the risky case, because the call runs without the beta you asked for and no exception tells you. Search Ruby code for `betas:` on `client.models`. In all three languages the fix is to call the beta namespace: `client.beta.models`, or `$client->beta->models` in PHP.